Two Docker Compose machines now link Claude to a wind farm operator's turbine-reading tools, and an engineer writing the runbook can't decide which one owns the certificate. His draft says each machine makes its own.

For a Claude Enterprise MCP tunnel on several Docker Compose hosts, the roles are not equal. The first host is simply the one that was set up first. It ran the setup component, unless the operator uses its own server certificate. A host added later doesn't get a separate identity: it uses the first host's server certificate and the first host's certificate authority (CA). His runbook should name the original machine as the first host and record that the second machine relies on `data/tls.crt` and `data/tls.key` copied from it.